Bash is the access path between Claude and a triggered Agent Skill on Claude Platform. A Skill is a directory with its main instructions in `SKILL.md`, and it is triggered when a request matches its description. A first bash command reads `SKILL.md` and brings the instructions into the context window. If those instructions point to other files, such as `FORMS.md` or a database schema, further bash commands read them. Executable scripts that the instructions mention are run through bash, and Claude gets back their output.